**One failed read can hold back both metadata documents**

Up to 24 hours can pass before Claude picks up a fix to `resource` or another OAuth metadata value on a Claude Enterprise MCP tunnel, if it fails to read either the authorization server's or the MCP server's document. When both are readable, a sign-in refreshes anything older than 5 minutes. This joint handling applies with split metadata or a Tunnel OAuth configuration, whose own issuer and endpoints are unaffected. The delay comes from Claude's saved copy of the metadata, which you have no way to clear.